An ice-cream distributor's delivery planner consults a second model about tight schedules. The code reviewer likes small diffs and suggests an update payload that names the new second model and nothing else, on the theory that unmentioned values stay put.

The theory fails for this agent. It runs on Claude Managed Agents (beta), and the `multiagent` block on the retrieved agent, where the advisor (that second model) is set, has the `coordinator` type. With that type, every setting missing from the block in an update takes its default value.

The safe procedure has three steps: retrieve the agent, copy its complete `multiagent` block, and change only the advisor's model before sending the block back. The trimmed payload works for the other type, `multiagent_20261001`, which accepts `type` and `advisor` alone and keeps the rest. The new advisor must also pair validly with the agent's model.